next-steps, the community plugin that lists up to three suggested prompts above the input box after each turn, has a display limited to one surface. Its README says: "Suggestions draw in the terminal. Other surfaces show nothing." The numbered buttons that the plugin renders above the prompt are therefore something a user sees only in a terminal session.